**Cowork in the cloud and Dispatch**

Cowork in the cloud and Dispatch are Claude Enterprise features that are available to use but not covered under Anthropic's Business Associate Agreement (BAA). Their availability depends on one organization setting. When the HIPAA configuration is applied to Claude Code (local mode) and Cowork (local mode), neither Cowork in the cloud nor Dispatch is available.